**Asking an agent about test runs and cases**

Updating a test case within a run can be a one-line request to an AI agent, such as "Mark TC-156 as passed in RUN-12" or "Assign TC-156 in RUN-12 to alice@example.com". Other requests look for flaky tests from the last 3 days, show runs from the last hour, list failed cases from the latest run, debug the failing case "visual.spec.js", create a manual test case for checkout, or list releases for project xyz. All of these come from the Usage Examples in the TestDino Plugins README.